**Users have disabled certain connectors and set some tools to ask first. Do those choices survive the Claude Desktop migration to the Enterprise Admin Console?**

They do with Claude Desktop 20.12914.0 or later and automatic import on. From that version, the migration carries over a user's choice to turn off a tool or connector, and the choice to have Claude ask before it uses a tool.

There are two exceptions. The choices don't carry over to a connector that has a different name in your organization. And on some earlier versions of Claude Desktop, tools that users had turned off are on again after the move, so users on those versions should look over their tool settings.